**Q: How are machine-to-asset matches presented during floor-view setup in Claude for Manufacturing, and where do the candidate asset names come from?**

The `daily-production-report` skill lists what was read in one table per zone or area, following the drawing's own order and never as one long list. Each machine gets a row holding the verbatim label, the read mark (`clear` or `unsure`), the position in plain words such as "Cell B, upper left", and the proposed asset match. The match shows both spellings verbatim, as in this example:

`Haas VF4 #2` → `HAAS-VF4-02`

It also gives the reason: name, cell, or both. Candidate assets come from the asset list of the plant's consolidated dataset, not from memory of earlier runs.